Five batch job endpoints plus one synchronous endpoint make a total of six for transcription through Zoom. The batch group shares the path prefix `/aiservices/scribe/jobs` and covers submitting, listing, checking and cancelling jobs, as well as listing a job's files. The lone synchronous call is `POST /aiservices/scribe/transcribe`, identified by the operation ID `createFastAsr`. Together they form the Zoom AI Services Scribe API as inventoried by the Zoom plugin's scribe skill in Anthropic's knowledge-work-plugins repository.